# How to prepare the directory for a Claude Enterprise MCP tunnel on Docker Compose

An MCP tunnel in Claude Enterprise lets you add your organization's MCP servers as connectors in claude.ai. You run its tunnel stack on a Linux host with Docker Compose 2.24 or later. These steps, in bash or zsh, prepare the stack's directory. Anthropic's files are a reference deployment, and adapting them to your organization's security requirements is your job as the deploying engineer.

**1. Check for a name collision.** If this host already runs a tunnel stack from a directory called `mcp-tunnel`, pick another install name first. Reusing the name replaces the running stack's containers and can overwrite its files.

**2. Create the directory and `.env`.** The file holds four values: the tunnel ID, the tunnel domain, and two image addresses pinned by digest.

```bash
mkdir -p mcp-tunnel/config && cd mcp-tunnel
cat > .env <<'EOF'
TUNNEL_ID=tnl_01...
TUNNEL_DOMAIN=abc123.tunnel.anthropic.com
PROXY_IMAGE=us-docker.pkg.dev/anthropic-public-registry/images/tunnel-gateway@<gateway-digest>
TUNNEL_CLIENT_IMAGE=us-docker.pkg.dev/anthropic-public-registry/images/tunnel-client@<client-digest>
EOF
```

Replace the ID, domain and digest placeholders with your own values.

**3. Create `data`.** The stack's containers run as user and group `65532:65532`, and this command gives the directory that same owner with mode `0700`:

```bash
sudo install -d -m 0700 -o 65532 -g 65532 data
```

Stay in this directory for the remaining deployment commands.

**4. Get the values checked.** The stack's setup component, which can create the certificates, has no way to detect a wrong domain. Ask an Owner (a claude.ai Owner or Primary Owner) to open the tunnel's page and compare its ID and domain with what you wrote in `.env`. On a Helm install, the file to compare is `values.yaml`.